Reaching GitHub, GitLab, Bitbucket or a container registry from a Claude Managed Agents (beta) sandbox on `limited` networking does not require listing each host. One setting opens five container hosts: `ghcr.io`, `download.docker.com`, `production.cloudflare.docker.com`, `auth.docker.io` and `registry-1.docker.io`. It also opens `bitbucket.org`, `gitlab.com` and six GitHub hosts: `github.com`, `api.github.com`, `codeload.github.com`, `raw.githubusercontent.com`, `objects.githubusercontent.com` and `release-assets.githubusercontent.com`. They belong to an Anthropic-maintained list, subject to change, that becomes reachable when the environment's `allow_package_managers` is `true`.